**Run check** is a button in the console on your self-hosted Claude Managed Agents server. Clicking it starts a risk detection check right away. Risk detection is the feature in which Claude reviews your agents' sessions for risky behavior every day, and this button lets you get a review now.